**Briefing: the webinar "DRI-ing Your Career"**

*Listing.* "DRI-ing Your Career" is a webinar listed on claude.com for October 13, 2026, from 10:00 to 11:00 AM PT. It belongs to the "Guest Lecture: Leadership in Engineering" series. The featured speakers are Jean Hsu, VPE at Circuit & Chisel, and Cate Huston, Fractional CTO at Twill. The views expressed in the session are the speakers' own, not Anthropic's.

*Subject.* The DRI in the title stands for Directly Responsible Individual. The session is about taking that role for one's own career, and it covers three themes: the power a person actually has to shape a career, how to build oneself when no one is offering to do it, and how to become coachable enough to grow from the hard moments.

*Argument.* The webinar's description opens with a claim about ownership: "Your career is yours. It always was - but when the market was hot, it didn't seem like you needed to think about it. Now you do." On this view, ownership of a career did not change hands when the job market changed. What changed is that people now need to think about it.

*Approach.* The description calls the topic personal and says that it therefore has no clear answers. What attendees are offered is a set of structures and prompts, meant to help each person figure out what makes sense in their own case.